**Where does "Sealed Safety Data" end up?**

*The term came up when I read about zero retention for Claude's most capable models. If nothing is retained, what is this data, and who holds it?*

Sealed Safety Data is the name for encrypted copies of your prompts and responses under Enterprise Frontier Safeguards (EFS). The copies go to a bucket in your own cloud account, and Anthropic doesn't retain the prompts and responses.

EFS is Zero Data Retention (ZDR) for eligible organizations that use Claude's most capable models. It launched in beta on November 23, 2026, on Claude Platform, Claude Platform on AWS, and Claude Models on Google Cloud (Anthropic managed).

One exception matters: a workspace on Anthropic-managed storage isn't on EFS, because Anthropic stores that workspace's Sealed Safety Data.